**Field guide: notices that Claude Code 2.1.359 added or clarified**

Claude Code 2.1.359 came out on January 5, 2027, with clearer notices in several places. Each entry gives where the notice appears, what it reports and how to use it.

**On exiting or pressing ←.** A warning appears when a sandboxed command is still running and will lose network access. If the command needs the network to finish, consider waiting for it. A related sandbox change came in the same release: once a command has had to run outside the sandbox, Claude returns to running the next commands inside it.

**On resuming a conversation.** If the conversation moved to the background and you resumed the old copy, that copy says so. It also shows the command that opens the newer copy, which you can run to switch over.

**In the agent panel.** A background agent reports two kinds of delay: waiting for a usage limit, and retrying once it has done so for a minute. The notice includes when the agent tries again, so you can decide whether to wait.

**In the error for a custom agent.** When the file that defines a custom agent was skipped, the error names that file and says why it was skipped. Open the named file and address the stated reason.

Since these notices date from 2.1.359, run `claude --version` to check the installed version if one fails to appear in a situation that matches.